**Q: Those little "Cooked for 1m 6s" lines in Claude Code are cute, but I'd rather not see them. Is there a setting? And can I say something to Claude when I approve a permission request?**

A line like "Cooked for 1m 6s" is a turn duration message. Claude Code 2.1.7 added the `showTurnDuration` setting to hide those messages, so that is the name to look for.

Your second request was covered by the same release. Version 2.1.7 added the ability to provide feedback when accepting permission prompts, so an approval can be accompanied by your comments.